Claude Whiteboards (beta) supports live collaboration on a shared board. Everyone who is on a board works on it live, and any of them can rearrange what's there. When you want to see what a teammate is looking at, you can follow that person around the board. The whiteboard is an artifact that you, your team, and Claude work on together.